A solar installer's east and west divisions run separate Claude organizations. A developer in the east copies the west division's ID correctly into her add-on inventory request, checks it twice, and still gets `404`.

The cause is her key's scope. In the Plugins API for Claude Enterprise, a `read:plugins` or `write:plugins` key reads and writes only the organization it was created in. On a read, naming another organization in the `organization_id` query parameter returns `404` for such a key, as it does for any key that can't read linked organizations.

She can use a key created in the west organization. If both divisions are linked under one parent, a `read:org_audit` or `read:compliance_org_data` key created for all linked organizations is the other route for reads.

Claude Console organizations and organizations with HIPAA readiness enabled cannot call this API.